`routes`, nested under `gateway.config` in the Helm `values.yaml`, tells a Claude Enterprise MCP tunnel stack which internal servers it can forward to. Each key is a route name and each value is an internal URL, and the stack needs one entry at minimum.

```yaml
gateway:
  config:
    routes:
      docs: http://docs-mcp.example.corp:8080
      search: http://10.0.12.7:9000
```

Names may use lowercase letters, digits, and hyphens. URLs take the form `scheme://host:port` and stop there, with no path after the port.